**Plugin, skill, and channel manager lists in Claude Tag**

A channel's own lists of plugins, skills, and channel managers are examples of configuration that the Claude Tag API doesn't show. Channel removal deletes them anyway, and the deletion can't be reversed. To see what is at stake, check the channel in claude.ai before sending the delete request. Only Claude Enterprise organizations can use the Claude Tag API, which is in beta.